Amara manages fundraising for a community theatre. She showed two different newsletter signup pages to two sets of visitors, and now she holds only raw tallies: how many people saw each page and how many signed up. The board wants to know which page to keep.

Her case matches what the Claude marketplace plugin "What If the Odds-Maker Built This", made by Lex from SigmaStudioz, says it is for. Under "What's included", the listing shows one item, labelled as a skill and named `what-if-the-odds-maker-built-this`. The skill's description says to load it "for decisions based on a comparison of two sampled groups, including raw counts such as purchases per visit, signups per visitor or failures per attempt."

Amara has two sampled groups and a decision that rests on comparing them. Her figures are signups per visitor, one of the three examples that the description names.